**Why a prompt hook runs when no one is typing**

A `/loop` iteration, any other session-scoped scheduled task firing, a background subagent's report to the session that launched it, and a message arriving in your main conversation from another session all have something in common in Claude Code: each one runs `UserPromptSubmit` hooks, just as a typed prompt does. On versions earlier than v2.1.328, output from code Claude ran in a Code Mode session also went through these hooks when code could run in the background, though only for the `command`, `http`, and `mcp_tool` hook types.